A new paralegal shows up for her first day at a law office, and Gideon, an Owner of the firm's Claude Enterprise organization, starts inviting her. Halfway through, he realizes that he never checked whether the firm has a spare place for her, and he considers backing out to buy one first.

He can keep going. On Claude Enterprise plans, a seat can be purchased while adding a new member. If no seat is available when someone is being invited, the inviter is prompted to purchase one.

A seat added during the annual term is prorated for the remainder of the billing cycle and charged immediately. Purchasing is open to Owners, Primary Owners and members whose custom role has the Billing permission set to "Can manage."